Running-shoe buying guides on a sports website draw on many lab tests and wear reports. Claude writes the summaries, and an editor keeps finding claims credited to the wrong report. No code is executed anywhere in the job.

Checklist workflows in an Agent Skill, meaning sequential steps that Claude copies into its response and checks off, also suit analysis without code. Anthropic's research synthesis example has five steps:

```
Research Progress:
- [ ] Step 1: Read all source documents
- [ ] Step 2: Identify key themes
- [ ] Step 3: Cross-reference claims
- [ ] Step 4: Create structured summary
- [ ] Step 5: Verify citations
```

Step 3 notes which document supports each point, and Step 4 organizes the findings by theme. Step 5 addresses the editor's complaint by checking that every claim references the correct document. If citations are incomplete, the workflow goes back to Step 3 to cross-reference the claims again.